An engineer transferred from the bridges office to the transit office, yet Claude for Government still lists him with his former colleagues. He wants to switch groups himself before his first day on the new team.

The value he is looking at is the **Organization** field on the **Account** tab, which names the organization he belongs to within his agency's tenant. Users of Claude for Government cannot move themselves from one organization to another, so there is no control for him to use. His route is to ask his organization's owner, the person who manages the organization's users, seats, and settings. The owner can pass the request along to a tenant administrator.